Grace is a consultant whose clients reach Claude in three ways: directly, through AWS, and through Google Cloud. She wants one reusable script that registers each client's trace collector.

The Create a Telemetry Destination requests, which register an OpenTelemetry endpoint for an organization, share the `anthropic-version: 2026-10-21` header and this body on all three platforms:

```json
{"endpoint_url": "https://gateway.example.com", "workspaces": {"type": "all"}}
```

Her script switches only the URL, the authentication, and one extra header:

- The Claude API uses `api.anthropic.com` with `Authorization: Bearer $ANTHROPIC_API_KEY`.
- Claude Platform on AWS uses `aws-external-anthropic.$AWS_REGION.api.aws` with SigV4 signing and also sends `anthropic-workspace-id`.
- Google Cloud (Anthropic managed) uses a project URL on `claude.googleapis.com` with a Bearer token from `gcloud auth application-default print-access-token`.

Every URL ends in `/v1/organizations/telemetry_destinations`.